High CPU and High Memory are the two default CloudWatch alarms in the AWS CDK stack of riv2025-long-horizon-coding-agent-demo, Anthropic's archived AWS re:Invent 2025 demo repository. Each has the same condition, written as ">90% for 2 periods". The infrastructure README suggests adding further alarms as needed and names three candidates: depleted burst credits on the EFS file system, an unhealthy service, and task failures. Those three are not among the default alarms.